**New to this. I gave my Claude API environment a silly placeholder name. Am I stuck with it, and is there a limit on how long a new one can be?**

You can rename it. The Claude API's beta Update Environment method, `POST /v1/environments/{environment_id}`, has an optional `name` body parameter that sets an updated name for the environment. The name has a minimum length of 1 and a maximum length of 256, so an empty string is too short. A rename request needs only that field in its JSON body:

```json
{
  "name": "python-data-analysis"
}
```

The method responds with a `BetaEnvironment` object, the resource that describes the environment, and it includes a `name` field.